**Our test server for self-hosted Claude Managed Agents is on an internal hostname with no TLS. Internal traffic is fine over HTTP for the login, surely?**

No. `cma-server-admin login` requires an `https://` URL, and being internal earns no exception. Plain `http://` is accepted for exactly three hosts: `localhost`, `127.0.0.1`, and `::1`. Your internal hostname needs HTTPS before developers can log in to it:

```bash
./cma-server-admin login https://cma.example.com
```

Run from the top of the extracted archive, the command opens your identity provider's sign-in page in a browser. After that it writes an `ant` CLI profile called `cma-server`. Remember the URL you used, because `ANTHROPIC_BASE_URL` has to be set to that same URL in the terminal you keep for the server.